**Reply to a department head about Claude spending controls**

You asked four things about our Claude Enterprise plan, and I have answered them in order.

First, the monthly cost chart. Usage and cost reporting per user or per time bucket comes from the Analytics APIs or the Usage and Cost Analytics API. The Spend Limits API does a different job: it sets a cap on each member, shows where a member's cap is inherited from, and lets us review and act on requests for a higher one.

Second, a shared budget for your group. A group spend limit does not work as a pool. It is a default for each member, and each person is gated against their own spend. If ten people inherit the group limit, one heavy user does not use up the allowance of the other nine. Members without a personal override inherit from their group (where group-based limits are in use), their seat tier or the organization-wide default.

Third, your lead engineer. We can give him a per-user override with `POST /v1/organizations/spend_limits`. It takes precedence over whatever he would inherit, and his row shows `source` as `user`.

Fourth, staff who ask for more. We list their requests with `GET /v1/organizations/spend_limit_increase_requests`, or read one by adding `/{id}`, and we get the context needed to decide. Each is then resolved with a `POST` to `/v1/organizations/spend_limit_increase_requests/{id}/approve` or `/v1/organizations/spend_limit_increase_requests/{id}/deny`.

One prerequisite depends on billing. Seat-based Enterprise plans must turn on usage credits, while usage-based plans do not have to set them up. I will check which type we have before we begin.